`for await` over `client.files.list()` is the TypeScript pattern for walking through uploads in the Claude Files API. Each pass of the loop hands over one file object:

```typescript
import Anthropic from "@anthropic-ai/sdk";

const client = new Anthropic();

for await (const f of client.files.list()) {
  console.log(`${f.id}: ${f.filename} (${f.size_bytes} bytes)`);
}
```

The output has one line per file, giving its ID, name and size. The call takes no beta header and needs SDK 0.119.0 or later. It cannot be used on Amazon Bedrock or Google Vertex AI, where the Files API isn't available.